**`tool.input`, `tool.output` and `tool.output_chars`**

`tool.input` and `tool.output` are attributes of the `agent.tool_execution` span, which Office agents emit once per tool call to a custom OpenTelemetry collector. They hold the serialized tool input and the serialized tool output, each limited to the first 4000 characters. Both carry user-generated content, and the collector receives them with no redaction or filtering. `tool.output_chars` records the full length of the output in characters, so it reveals when `tool.output` was truncated. Claude Enterprise organizations and direct-provider deployments (Amazon Bedrock, Google Vertex AI, gateway) can configure such a collector.